Treating it like a login, a developer at a public library sent an extra opt-in line only on the first call his cataloguing agent makes. He figured the later calls would inherit it.

That line is a beta header, and it works per request. On the Claude API, beta headers give access to experimental features and new model capabilities before they become part of the standard API. Claude Managed Agents, Anthropic's managed agent harness, is in beta, so every request to a Managed Agents endpoint needs one, whether it creates an agent, sets up an environment, or works with a session.

In raw HTTP he moves it into the client's default headers for those calls:

```http
anthropic-beta: managed-agents-2026-04-01
```

A feature's own page may give other header instructions, which then apply. The SDK and the `ant` CLI set the header for him.